A ferry operator's delay-announcement writer runs on Azure, and its developer wants it to call Claude without anyone copying a permanent key into the deployment. Workload Identity Federation (WIF) on Claude Platform lets the service prove who it is with a credential from Microsoft Entra ID, Azure's identity directory.

Two tokens are involved. Entra issues the first, a JSON Web Token (JWT) describing the workload's identity. The service presents that JWT to Anthropic at `POST /v1/oauth/token` and gets back the second, a short-lived Anthropic access token of the form `sk-ant-oat01-...`. Calls to the Claude API are authenticated with the Anthropic token.

The exchange depends on earlier setup: an app registration in the Entra tenant representing the Claude API audience, an identity for the workload, and, on Anthropic's side, a registered issuer, a service account and a federation rule matching the JWT's claims.